The Compliance API's Download Code Artifact Content endpoint uses `404` for two cases: the Artifact doesn't exist, or the API key cannot read it. It uses `503` when the content can't be produced right now. After a `503`, wait the number of seconds given in the `Retry-After` header. If that header is absent, retry with backoff.